**The `sessionStore` / `session_store` option of `query()`**

`sessionStore` (TypeScript) and `session_store` (Python) are the Claude Agent SDK options that attach a session store to a query. A session store, typed `SessionStore`, receives a mirror of the session's transcript while the query runs. TypeScript places the store in the `options` object of `query()`, while Python sets it on `ClaudeAgentOptions`. In both snippets, `store` is an existing store instance.

```typescript
for await (const message of query({
  prompt: "List the TypeScript files under src/",
  options: { sessionStore: store },
})) {
  // ...
}
```

```python
async for message in query(
    prompt="List the Python files under src/",
    options=ClaudeAgentOptions(session_store=store),
):
    ...
```